A student holding two historical documents cannot tell which one "this source" means. For that reason each guided analysis question in a social studies lesson has to say whether it concerns "Source A", "Source B" or "both sources". A lesson has 2–3 such questions, each written as `{student: <question>}` and stored in `lesson.json` under `shared.q1` to `shared.q3`. The rule comes from the `k12-lesson-plan-creation` skill in Anthropic's anthropics/k12-teacher-skills repository.